**Q: Can someone show a full async example in Java that prints Claude's text as it streams and also leaves me with the final `Message`?**

Use the Anthropic Java SDK's `MessageAccumulator`, the helper that builds a `Message` from streamed events. Inside the `subscribe()` lambda, the result of `accumulate(event)` chains straight into text extraction, so one expression records the event and prints its text. `client` is an `AnthropicClient`, and `createParams` is a `MessageCreateParams`.

```java
MessageAccumulator messageAccumulator = MessageAccumulator.create();

client.async().messages()
    .createStreaming(createParams)
    .subscribe(event -> messageAccumulator.accumulate(event).contentBlockDelta().stream()
        .flatMap(deltaEvent -> deltaEvent.delta().text().stream())
        .forEach(textDelta -> IO.print(textDelta.text())))
    .onCompleteFuture()
    .join();

Message message = messageAccumulator.message();
```

Keep the order shown: `onCompleteFuture().join()` waits for the stream to complete, and `messageAccumulator.message()` is read only after that.